**Self-test: outcomes and status codes in Claude Managed Agents**

Try each item before reading its answer. All of them concern the Claude Managed Agents beta endpoints.

**1. A `user.define_outcome` event, which states a goal for a session, omits `max_iterations`. What value applies, and how high could it go?**
The default is 3, and the largest permitted value is 20.

**2. May the same event omit `rubric`?**
No, `rubric` is required. It is either inline text or a file reference:

```json
{ "type": "text", "content": "Every figure is labeled with its year." }
```

```json
{ "type": "file", "file_id": "file_01..." }
```

**3. What does the echoed outcome event contain that the sent one did not?**
It comes back with `outcome_id` and `processed_at`.

**4. One request carries no API key, and another carries a key that isn't allowed to perform the operation. Which errors result?**
The first gets 401 `authentication_error`, which covers invalid and missing keys. The second gets 403 `permission_error`.

**5. A script sends requests in a tight loop and starts receiving 429. Where does it learn how long to wait?**
Status 429 is `rate_limit_error`, returned for too many requests, and the rate limit headers give the retry timing.

**6. How do 500 and 529 differ?**
Status 500, `api_error`, means an internal server error occurred. Status 529, `overloaded_error`, means the service is temporarily overloaded, and the client should retry with backoff.

**7. Both 429 and 529 lead to a retry. What guides the delay in each case?**
For 429 the rate limit headers indicate the timing, while for 529 the client applies backoff.